For a Claude Managed Agents agent to read from or write to the memory store mounted in its sandbox, attaching the store is only part of the setup. Memory stores, a beta feature that keeps text documents across sessions, are accessed with the same file tools as the rest of the filesystem. The required piece is the agent toolset, which the developer turns on during agent creation.